Gregory Kamradt's needle-in-a-haystack evaluation of November 2023 embedded a sentence about San Francisco in a long document of Paul Graham essays and asked Claude 2.1 about the most fun thing to do there. Claude 2.1 often failed to retrieve the embedded sentence and reported instead that the document lacked enough context to answer. Its replies were variants of "Unfortunately the essay does not provide a definitive answer about the most fun thing to do in San Francisco."